Before recommending an add-on to her team, an operations lead at a small publishing house likes to know exactly what it can do, action by action. For Lyrenth, a Claude marketplace plugin that turns public web pages into clean Markdown, the list has three tools:

- `read_url` reads a single page.
- `read_urls` reads a batch of up to 20 URLs in one call.
- `check_usage` reports the plan tier, credits used, credits remaining and the reset date.

Two of the three fetch content, and the third reports on the account. An editor checking one article needs `read_url`, an editor with a reading list needs `read_urls`, and the lead herself can see where the credits stand through `check_usage`.